# Troubleshooting: reading a multiagent event stream in Claude Managed Agents

These entries cover coordinator sessions in Claude Managed Agents (beta) with the Python SDK. A coordinator is an agent that delegates to subagents, and an advisor is a stronger model that it can consult mid-turn. `BETAS` is `["managed-agents-2026-04-01"]`.

**The monitoring loop has no stopping point.** Break out of it on the `session.status_idle` event.

**The log doesn't show which teammates started or answered.** A `session.thread_created` event marks a new thread and carries `agent_name`. An `agent.thread_message_received` event marks an incoming report and carries `from_agent_name`.

**A thread named `anthropic.advisor` appears, although no subagent has that name.** That short-lived thread is an advisor consultation. Its guidance arrives under the same event type as a subagent report, so check whether `from_agent_name` equals `"anthropic.advisor"`.

```python
with client.beta.sessions.events.stream(session.id, betas=BETAS) as stream:
    for ev in stream:
        if ev.type == "session.thread_created":
            print(f"[spawn] {ev.agent_name}")
        elif ev.type == "agent.thread_message_received":
            if ev.from_agent_name == "anthropic.advisor":
                print("[advice] advisor guidance received")
            else:
                print(f"[report] {ev.from_agent_name} returned")
        elif ev.type == "session.status_idle":
            break
```

**The run is over and the raw reports weren't printed.** They remain in the event log. List the events, keep the received messages, and join the text blocks in each `content`. The result is each subagent's `send_to_parent` payload, which is its report to the coordinator, along with the advisor's guidance.

**The advisor's message prints as an empty string.** Advisor content can be withheld, so supply a placeholder.

```python
for ev in client.beta.sessions.events.list(session.id, limit=1000, betas=BETAS):
    if ev.type == "agent.thread_message_received":
        body = "".join(b.text for b in ev.content if b.type == "text")
        print(ev.from_agent_name, body or "[redacted]")
```